Sofia looks after a wine club's recommendation assistant. A member's saved price range seems to have shifted over several visits, and she wants to see how the notes evolved, not only what they say today. The notes live in a Claude Managed Agents memory store, a persistent set of files, and each write to it is recorded as an immutable version with the session responsible.

To review that history with the Anthropic Python SDK, Sofia uses `client.beta.memory_stores.memory_versions.list(...)`. This differs from `client.beta.memory_stores.memories.list(store.id, view="full")`, which lists the store's files with their content, where `store` is the member's memory store. The SDK adds the required `anthropic-beta` header for both, as it does for every method under `client.beta`. Memory stores are in public beta, and the API may change before general availability.